Section 3 Objectives and Endpoints of the FDA clinical protocol template, supplied with the clinical-trial-protocol skill in Anthropic's anthropics/healthcare repository, asks for its content in table format. The table describes the study objectives, the endpoints, and the justification for selecting those particular endpoints. Its aim is to articulate clearly how the chosen primary and secondary endpoints are linked to achieving the primary and secondary objectives, and to explain why they were chosen.